Return (Enter on Windows), pressed on a text box in Claude Slides, starts text editing from the keyboard. Claude Slides is the artifact template for presentations in Claude. The cursor begins at the end of the existing text. Type your changes, then press Escape or Tab to finish; the change is kept. Tables behave differently: Tab and Return move between cells, so you finish editing a table with Escape or Cmd+Return (Ctrl+Enter on Windows).